**Why does my `ant apply` plan list agents and skills I never wrote for Claude Managed Agents? I pointed it at a folder that also holds a Claude Code plugin.**

The folder argument is the cause. Given `.` or any directory, `ant apply` walks it and also creates whatever else looks like a resource. A Claude Code plugin's `agents/*.md` and `skills/*/SKILL.md` files match, so they join the plan even if you have never read them.

Pass the specific files by name instead, and preview first:

```sh
ant apply --dry-run -v agents/support.md environments/support.yaml
ant apply agents/support.md environments/support.yaml
```

Should the plan still create or change something you did not write, stop and find out why before approving it.